**What date parameters does a TRES Finance ledger link accept, and what do I use for an arbitrary range?**

The `tres-ledger-link` skill in the TRES Finance plugin for Claude Code documents three. `fromDate` and `toDate` are UTC dates in `YYYY-MM-DD` format. `dateType` takes one of `Month to date`, `Year to date`, `Last 30 days`, `Last month`, `Before this month`, `Custom date`, `All time`, `Year` or `Quarters`, with spaces URL-encoded. An arbitrary range uses `Custom date`:

```
?fromDate=2026-04-01&toDate=2026-04-30&dateType=Custom%20date
```

`Last 30 days` is the default, so `dateType` is omitted for it. With `dateType=All%20time`, the `fromDate` and `toDate` values are ignored, and the skill says to leave them out of the link.